The Code Modernization plugin, listed in the Claude marketplace on claude.com for guided modernization of legacy codebases, is started with a single slash command:

```
/modernize
```

That command is the entry point to the plugin's guided process. From there the user gets an assessment, an interactive map, the business rules mined from the code, and a plan to approve.